**Q: Using the Anthropic Ruby SDK, how do I tell whether Claude replied with text or asked to run a tool?**

Check the class of each block in `response.content`. The Ruby Model Context Protocol (MCP) client tutorial sorts them with a `case` statement inside its `process_query` method:

```ruby
tool_uses = []
response.content.each do |block|
  case block
  when Anthropic::Models::TextBlock
    final_text << block.text
  when Anthropic::Models::ToolUseBlock
    tool_uses << block
  end
end

return final_text.join("\n") if tool_uses.empty?
```

An `Anthropic::Models::TextBlock` holds prose in `block.text`, which is collected in the `final_text` array. An `Anthropic::Models::ToolUseBlock` is a tool request and has `id`, `name` and `input`. Once a response contains no tool-use blocks, the method returns the joined text.